An airline's baggage-claim assistant is moving clouds. It was built on the Claude API directly, and one regional team wants Amazon Bedrock while another prefers Microsoft Foundry. The lead engineer asks whether the team's runbook for declined requests still applies.

Claude's refusals and fallback troubleshooting covers empty responses, repeated refusals, and refusals that no fallback retried. It lists stable support on all of these platforms:

- Claude API
- Amazon Bedrock
- Amazon Bedrock (bedrock-runtime)
- Claude Platform on AWS
- Claude Models on Google Cloud (Anthropic managed)
- Claude Models on Google Cloud (Google managed)
- Microsoft Foundry

Both destinations are on the list, each marked stable. A refusal is a request that Claude declined, and fallback is a retry on another model. The runbook's first step stays the same: check `stop_reason` for `refusal` before reading `content`.